The math-proof solo skill, in Anthropic's anthropics/claude-plugins-official repository, frames its work as a pure reasoning task: there is no web access and no code execution. The shell may be used for nothing except `mkdir`, `cp` and `cmp`. The skill also tells Claude to work unattended and never stop to ask questions, on the grounds that no one is there to answer them.